**Restoring a dropped link between your terminal and your phone**

When the link that lets claude.ai/code or the Claude app reach your interactive Claude Code session fails, read the reason first. It appears as a notification and in the conversation, and the `/rc` indicator switches to a failure state. If the reason doesn't say that the session changed elsewhere, reconnect with this command:

```text
/remote-control
```

The command may answer with a dialog that says `Remote Control isn't connected.` and names a step to take. Typical steps are running `/login`, or choosing **Continue** and retrying. This is how Claude Code's Remote Control feature recovers from a failed connection.